**Revoke vs. unlink for a cloud account linked to Anthropic: same thing?**

No, they are separate actions. Revoking removes the verification access that you granted Anthropic in your cloud during setup, such as the `AnthropicVerification` role on AWS or the Reader role on an Azure subscription. You can do that yourself at any time, and the account's page in the Verification Portal explains the steps under **How to revoke**. The account remains linked afterward. For an AWS account or a Google Cloud project, the cost of revoking is that you can't refresh the linked account until you grant the access again.

Unlinking ends the link between the cloud account and your Anthropic organization, and you can't do it yourself. Your Anthropic account team or Anthropic support handles it.